The Modern Web Guidance skill, from the plugin of that name in the Claude marketplace, can start in two ways. It activates automatically when the coding agent works on web UI, layout, scroll/motion features, performance optimization or Web APIs. A user can also invoke it directly instead of waiting for the automatic activation.